**An error response means nothing was saved, surely? I just log failed workspace limit updates and move on.**

That holds for validation failures only. The Set Workspace Rate Limits endpoint of the Rate Limits API validates the full request first, then applies the `limits` entries one at a time. If applying an entry fails, you get an error, and the entries before it stay applied. The workspace can end up partially updated.

Sending the identical request again is safe, because every entry sets or clears an absolute value. Be aware of one side effect: if someone else changed one of the limiter types named in your request in the meantime, the resend replaces their change. Types the request doesn't name keep their values. The endpoint is not available on Claude Platform on AWS.